**Q: My Claude API chat app sends the entire conversation, screenshots and all, on every request. Is there any way to stop resending it?**

Yes, message threads do this. A message thread keeps the conversation on the server, so after the first call you send only your new messages along with the ID of the previous response. The system prompt, tools, and earlier turns stay out of the later requests. The benefit grows as the conversation gets heavier: a history full of images, documents, or hundreds of tool results is a large upload that the API would otherwise have to validate and tokenize again on every call. Message threads are a beta feature, enabled with the flag `message-threads-2026-08-12`.